**Do I need to name the connected app in every Claude prompt?**

*Q: I've been starting each request with "use Linear to…" or "using Google Drive…" because I figured Claude ignores my connected apps otherwise. Is that necessary? It's getting tedious.*

You can drop the habit. After you connect an app through a connector, the link that lets Claude reach your apps and services, Claude can bring that app into a conversation by itself when it suits what you're asking for. Naming it each time isn't required.

For example, with Linear connected, you can write "Create a new issue for the login bug," and Claude will use Linear to create the issue in your workspace, even though the request never mentions Linear.